**What a Cowork plugin is**

Cowork is Anthropic's product for handing work to Claude. Anthropic says it built Cowork to bring the power of Claude Code to everyone, and it describes the working arrangement in one line: the user sets the goal, and Claude delivers finished, professional work.

Plugins extend that arrangement. When Anthropic announced plugin support in Cowork, it defined a plugin as a bundle of any skills, connectors, slash commands, and sub-agents. Packaged together, these components turn Claude into a specialist for a particular role, team, and company.

A goal tells Claude what the result should be. A plugin adds standing instructions about the way to get there, and Anthropic names four things that a user can specify through one:

1. How the user likes work done.
2. Which tools and data Claude should pull from.
3. How Claude should handle critical workflows.
4. What slash commands to expose.

Anthropic's claim is that a team which sets these out gets better and more consistent outcomes.

All four kinds of component share one property: they are file-based. A skill, a connector, a slash command, and a sub-agent each exist as files, and Anthropic gives this as the reason plugins are easy to build, edit, and share. The company also suggests using Claude itself to customize each plugin until it fits the user and the user's team.